A `_meta` key that begins with `io.modelcontextprotocol/` but is not among the keys reserved by the core Model Context Protocol (MCP) 2026-07-28 specification may come from an official MCP extension, because that is the prefix under which official extensions define additional metadata keys. A vendor's own prefix is what a third-party extension uses for its keys. To learn what such a key means, whether official or third-party, look in the documentation of the extension that defines it.